**No Sonnet, Haiku or Opus 4.x advisor for five executors**

Five executors (top-level request models) in the Claude API's beta advisor tool refuse every Sonnet, Haiku and Opus 4.x advisor. Their closed list has nine names: Claude Opus 5, 5.5 and 5.6, plus Claude Fable and Claude Mythos in versions 5, 5.1 and 5.2. Where an organization doesn't meet the data retention requirement of the `claude-opus-5-6` advisor, that choice returns a 400 and `claude-opus-5-5` is the replacement. The executors bound by this list are `claude-mythos-5`, `claude-fable-5`, `claude-opus-5`, `claude-opus-5-5` and `claude-opus-5-6`.